# The ClinicalTrials.gov connector for Claude: the registry behind the tools

ClinicalTrials.gov is the largest clinical trial registry in the world. The National Library of Medicine (NLM) at the National Institutes of Health (NIH) manages it, and it holds more than 500,000 registered trials across 221 countries and territories. Claude reaches this registry through the ClinicalTrials.gov connector, a remote connector that gives Claude access to ClinicalTrials.gov API v2. Once it is connected, Claude can search trials, analyze endpoints (the outcome measures of a trial) and support clinical, regulatory and patient-supporting research workflows.

## Where the data comes from

Study sponsors submit the registration data. It is stored in a PostgreSQL database that is updated daily, and the connector's queries go to the RESTful API v2 that accesses this database. Records have structured fields for conditions, which use MeSH terminology, and for interventions, locations, eligibility criteria, outcome measures and study design parameters.

Two rules govern what sponsors must submit. Under FDAAA 801, every interventional trial of an FDA-regulated product has to be registered before enrollment begins. Results are due within one year of study completion.

## How Claude reaches the data

Six primary tools each open a different dimension of the trial data:

1. `search_trials`
2. `get_trial_details`
3. `search_by_sponsor`
4. `search_investigators`
5. `analyze_endpoints`
6. `search_by_eligibility`

Four of the names begin with `search`, and those tools find trials or the investigators and sites that run them. Of the other two, `get_trial_details` retrieves the protocol of a specific trial and `analyze_endpoints` compares outcome measures.